**If Claude prompt caching breaks during my cost tests, something will flag it, right? So a cost jump must mean the new setting is simply pricier?**

Don't count on a flag. The dominant failure mode of prompt caching on the Claude API is silent invalidation: a change to the model or the effort level can turn a healthy cache into a broken one without announcing itself. What you see is a cost regression, and it looks like model behavior even though the cache is the real cause.

Before you blame the new model or effort setting, rerun the caching health check. Verify that breakpoints are set, that nothing dynamic sits in the cached prefix, and that responses report a nonzero `cache_read_input_tokens`. Only then is the cost figure worth comparing.